**Six scorecards and a meeting after lunch**

A nursing manager has six interviewers' written feedback on one candidate and no time to line it all up before the panel meets. Claude Cowork fits this job. Claude Academy describes it as the interview debrief synthesis use case, an HR workflow of about 10 minutes.

She puts the scorecards, the role's competency rubric and the interview plan into one folder and points Cowork at it. She then asks Cowork to synthesize the scorecards into a debrief brief, a document showing where the panel agreed, where it split and what it needs to resolve. Cowork writes the brief back to the same folder. Her prompt tells Cowork not to recommend hire or no-hire: the brief organizes the evidence, and the decision stays with the panel.